Dev runs a two-person app studio and is sketching a checkout test: tap a product, scroll down, enter an address, pause, then capture the result. He wants to know whether ready-made actions exist for an AI agent or whether he must write each one.

Android-MCP, a lightweight MCP server for Android, comes with what its Claude marketplace listing calls a "Rich Toolset for Mobile Automation". These are pre-built tools for gestures, keystrokes, capture, device state and more. The listing names nine of them:

- Click
- Snapshot
- LongClick
- Swipe
- Type
- Drag
- Press
- Notification
- Wait

Dev can hold his planned steps against these nine names to see what an agent connected to Android-MCP has available. Because the tools are pre-built, they arrive with the server.